**Troubleshooting: a streamed refusal fallback behaves differently after porting from Python to TypeScript**

*Setup.* A service used `BetaRefusalFallbackMiddleware` in the Python SDK for the Claude API and now uses `betaRefusalFallbackMiddleware()` in the TypeScript SDK. Both are the beta client-side middleware that retries a request on listed fallback models after `stop_reason: "refusal"`. Requests are streamed.

*Symptom: refusals at the very start of a stream now reach the application.*
Look at whether those refusals had a credit token. When a tokenless refusal comes before any output, Python retries it, as do Go and PHP. TypeScript hands it back, and so do C#, Java, and Ruby. The TypeScript `onError` option is called when a streamed refusal reaches your code, and one of its `kind` values is `no_credit_token`.

*Symptom: an entry's `output_config` seems to be ignored.*
This is expected on a TypeScript stream. Together with C#, Java, and Ruby, TypeScript applies just two entry fields to streamed retries: `model` and `speed`. The Python, Go, and PHP middleware applies the whole entry.

*Symptom: no second `message_start` appears, so the logs show no handover.*
No SDK emits one. Fallback events join the existing stream under the original `message_start`. Detect each handover by its `fallback` block, and read `usage.iterations` from the last `message_delta`.

*Symptom: the fallback model sometimes continues the partial text and sometimes doesn't.*
Continuation happens only where the refusal permits it. If the API turns down the continuation request, the middleware makes one further attempt that leaves the continuation out.